Sending feedback to Anthropic about its personal agent takes only a plain-language message to the agent itself, describing a wish or a problem, after which the agent files a report for the team. Anthropic lists three areas as still in flux: approval frequency, the way people sign in, and how accurately the checks for sensitive information separate private details from harmless ones. The agent that takes these reports is Claude Duet.